Claude can help clinical development teams draft clinical trial protocols, flag risky endpoints, and trace findings back to their sources. Working with the sample Clinical Trial Protocol skill, Claude drafts from the files a team attaches and uses similar trials and FDA guidance as references. The draft it produces is not medical, legal or regulatory advice. Clinical, regulatory and legal experts need to review it, and a biostatistician should confirm the sample size.